**`let mut results = batches.results(&batch.id).await?` explained**

`batches.results(&batch.id).await?` gives Anthropic Rust SDK code access to the result lines of a batch in the Claude Message Batches API. Call it once the batch has ended, meaning its `processing_status` is `MessageBatchProcessingStatus::Ended`. Bind the return value with `mut` and consume it in a `while let` loop over `try_next()`:

```rust
let mut results = batches.results(&batch.id).await?;
while let Some(line) = results.try_next().await? {
    let id = line.custom_id;
    // match line.result here
}
```